**Q: I found a RUNBOOK.md in the Flutter folder of the Zoom plugin for Claude. Does the skill need that file to work?**

No. The file is the Video SDK Flutter 5-Minute Preflight Runbook, and it describes itself as an operational convention that is recommended, not a required skill file. The skill's entrypoint is `SKILL.md`.

The runbook belongs to the partner-built Zoom plugin in the GitHub repository anthropics/knowledge-work-plugins, at this path:

```
partner-built/zoom-plugin/skills/video-sdk/flutter/RUNBOOK.md
```

Its purpose is timing. You go through it before starting deep debugging of a Zoom Video SDK integration for Flutter. It covers the integration surface, credentials, lifecycle order, event handling, cleanup, quick probes and a short decision tree.